The current Lead Maintainers of the Model Context Protocol (MCP), who hold final decision authority over the project, are David Soria Parra and Den Delimarsky. The current Core Maintainers, who drive overall project direction, are listed as Peter Alexander, Caitie McCaffrey, Kurtis Van Gent, Clare Liguori, Paul Carleton and Nick Cooper.